A maintenance analyst at a shipping company needs to know which suppliers are connected to a recent engine failure. One report names the faulty part, another says who made it, and no single document holds the whole chain.

The Claude Cookbook guide "Knowledge graph construction with Claude" handles this as a multi-hop question, one that chains facts that never co-occur in a document. The documents are first turned into a knowledge graph, with entities as nodes and typed relations as edges. The relevant subgraph is then serialized as text triples and passed to `claude-sonnet-5-5` in the prompt, using the Python `anthropic` SDK. A triple from the guide's Apollo example looks like this:

```
(Neil Armstrong) --[commanded]--> (Apollo 11)
```

The chain only works if extraction found the edges and entity resolution unified the duplicate nodes, so that edges from different documents actually meet.